Internal help desk is an agent idea in the Agent SDK workshop (anthropics/agent-sdk-workshop) in which employee questions are routed against internal docs. It belongs to the group of ideas that work with the workshop's existing tool library, where it maps to the `knowledge` and `memory` tool categories. Its two sub-agents are `classifier` and `researcher`.